The development standards in the sample REST API prompt of Anthropic's guide "Scaling agentic coding across your organization" are ESLint configuration with consistent code style, proper error handling throughout the application, comprehensive logging for debugging, clear code comments and documentation, and a Git-ready project with a proper `.gitignore`. The prompt then ends with this instruction to Claude Code: "Please implement this as a production-ready API that follows Node.js and REST API best practices, with emphasis on security, maintainability, and comprehensive testing."